A workshop moderator wants to know which of her attendees is struggling with a weak connection, and Declan is building the Windows tool that she uses. Methods such as `GetVideoConnQuality` in the Zoom Meeting SDK for Windows cover only the local user, so they cannot tell him about anyone else. Real-time quality updates for all users come through the `onUserNetworkStatusChanged` callback, which the app overrides in a class that implements `IMeetingServiceEvent`:

```cpp
class MeetingServiceEventListener : public IMeetingServiceEvent {
public:
    void onUserNetworkStatusChanged(
        MeetingComponentType type,
        ConnectionQuality level,
        unsigned int userId,
        bool uplink
    ) override {
        std::cout << "[QUALITY] User " << userId
                  << " quality: " << level << std::endl;
    }

    // ... other IMeetingServiceEvent methods
};
```

Each update carries a `userId`, which lets Declan's tool tie a quality level to a specific participant. The pattern is from the service quality example in the Zoom plugin of Anthropic's knowledge-work-plugins repository.